**Purchase order tools in the Zoho Books plugin**

The Zoho Books plugin in the Claude marketplace provides four tools for purchase orders:

```
create_purchase_order
update_purchase_order
get_purchase_order
list_purchase_orders
```

Their names cover create, update, get and list operations. These tools are part of a plugin that connects MCP (Model Context Protocol) to Zoho Books for automated billing and finance workflows. Its listing cautions that Anthropic does not control which tools developers make available.